# A plugin connector that is visible but unusable

Seeing a plugin's remote MCP server among the connectors in Claude Desktop on 3P doesn't prove that Claude can use it. The app ships with its own Claude Code version, which may skip a `.mcp.json` entry that passed in the terminal, and the skipped server keeps appearing as a connector. For that reason, a newly added server gets two checks: a test in Claude Desktop itself, and a terminal run of `claude plugin validate <plugin-folder>` against the plugin's own folder.